Materials that carry the wrong privilege label can cause problems in discovery if privilege is challenged later on. To head that off, doubts about whether privilege applies should go to the attorney and be settled first, ahead of the creation of any investigation files. This ordering is set out in the internal-investigation skill, which is part of the employment-legal plugin in Anthropic's claude-for-legal repository.